Filtering out blocks that look blank before saving a conversation can discard reasoning that the Claude API expects back. A response from Claude can end normally and still have a block with no summary text in it. The test for returning such a block is its `signature`, the encrypted record of the full thinking: if one is present, the block is sent back like any other. The blank value sits in the block's `thinking` field, and code that reads this field always has to allow for an empty string.